**Q: Went looking for yesterday's bash tool audit records and found no log file anywhere. Where did they go?**

Most likely to `stderr`. That is the default destination when the Python audit logging for Claude's bash tool is configured like this:

```python
import logging

logging.basicConfig(level=logging.INFO, format="%(asctime)s %(message)s")
```

To keep the records, point them at a file or at your logging pipeline.

While you're changing that, add identifiers that connect each record to the request in your application. Two useful ones are the end user and the `tool_use_id`, which is the ID that ties a `tool_result` to the `tool_use` block in which Claude requested the command through the Claude API. With those fields you can trace a logged command back to the request that led to it.